**`BetaManagedAgentsMCPServerURLDefinition`**

`BetaManagedAgentsMCPServerURLDefinition` is an object in the beta Claude Managed Agents API that represents a URL-based MCP server connection as returned in API responses. Three fields make it up. The `type` field has the value `"url"`, and both `name` and `url` are strings. None of the three is marked optional.

```
BetaManagedAgentsMCPServerURLDefinition object
  type: "url"
  name: string
  url: string
```